**`created_at` is per inference call, not per message**

`created_at` on a Compliance API local session message (Claude Enterprise, sessions on users' machines) is the timestamp of the inference call from which the message was reconstructed. Every message rebuilt from one call shares it, so a user prompt and the assistant reply after it can both read `2026-07-09T14:02:11Z`. Keep messages in the order that the endpoint returns them instead of re-sorting by this field. A message's `id` remains stable while its turn is retained.